**Q: Reviewing our message-history builder for a Claude API agent. What should I check so parallel tool calling keeps working?**

Check two things in the user message that answers a turn with several `tool_use` blocks (Claude's tool calls).

First, all the tool results travel in a single user message. A history that spreads them over several user messages breaks this rule.

Second, every `tool_result` block sits ahead of any text content in that message. Text is allowed, provided it comes last:

```json
{
  "role": "user",
  "content": [
    {"type": "tool_result", "tool_use_id": "toolu_01", "content": "San Francisco: 68°F, partly cloudy"},
    {"type": "tool_result", "tool_use_id": "toolu_02", "content": "2:30 PM PST"},
    {"type": "text", "text": "Please answer in two sentences."}
  ]
}
```

Both rules hold whichever way you executed the calls, concurrently or one by one.